An agent's capabilities can grow without its infrastructure being radically redesigned if the system is assembled from separate parts. One way to arrange this keeps prompts in centralized configuration files or libraries and makes each tool a discrete module that can be reused. Each agent is then defined when it is needed and draws on only the tools or resources that its task calls for. Anthropic calls this a composition pattern and presents it under "Practice modular design" in the guide "Building effective AI agents."